**A Review Checklist for a Draft Prompt**

These checks come from the core techniques in Anthropic's article "Best practices for prompt engineering for 2026," which addresses AI models in general. Run through them before sending a prompt.

**Explicitness**
- The prompt leads with a direct action verb such as "Write," "Analyze," "Generate" or "Create."
- It skips preambles and gets straight to the request.
- It states what the output should include, not just what to work on.
- Quality and depth expectations are specific.

**Context**

Anthropic lists four occasions for adding context. Add it if the model needs to know:
- the purpose of the output or its audience,
- why certain constraints exist,
- how the output will be used, or
- what problem you are trying to solve.

**Specificity**

A prompt is specific enough, by the article's standard, when it includes:
- clear constraints, such as word count, format and timeline;
- relevant context, such as who the audience is and what the goal is;
- the desired output structure, such as a table, list or paragraph;
- any requirements or restrictions, such as dietary needs, budget limits or technical constraints.

**Permission to be uncertain**

Confirm that the prompt explicitly lets the model express uncertainty instead of guessing. Anthropic says this reduces hallucinations and increases reliability, and that responses become more trustworthy when the model can acknowledge limitations. In its example, a request to analyze financial data and identify trends ends with this sentence: "If the data is insufficient to draw conclusions, say so rather than speculating."